The optional `version` field in a Claude Managed Agents (beta) skill reference accepts `"latest"` or a specific version number. Leave it out of an entry in the agent's `skills` array and `"latest"` is selected. The field is not reserved for custom skills made with the Skills API: Anthropic's pre-built skills accept a specific version number too. These two Python entries are equivalent:

```python
{"type": "anthropic", "skill_id": "xlsx"}
{"type": "anthropic", "skill_id": "xlsx", "version": "latest"}
```